Timing in Claude Code Review is chosen repository by repository: a pull request can be reviewed once after it is created, after every push, or on request through an `@claude review` comment. Drafts and pull requests from forks receive no automatic review under any of the three. The options appear as **Once after PR creation**, **After every push**, and **Manual (@claude review)** in the setting named **Review runs**.